An agent in a new agent-sdk-workshop breakout needs mock data to work with, and that data has to line up with the tool categories chosen for the agent. In Anthropic's agent-sdk-workshop repository, where a breakout is an agent scenario that attendees run, the format is JSON, and an author who needs the expected shapes looks them up in `02-breakouts/freeform/data/README.md`. The finished files go into the breakout's own `data/` directory.